**Can I create a `bearer` credential in a Claude Tag Bundle with an empty `headers` list as a placeholder and fill it in later?**

No. The `headers` list needs at least 1 entry, and the Claude Tag API (beta, for Claude Enterprise organizations) answers an empty one with `400` and no error code. The upper bounds produce the same response:

* At most 16 entries in `headers`
* At most 128 bytes for each header's `name`
* At most 8,192 bytes for each header's `value`

Add the credential once you have the real header. If you change the headers afterward, remember that sending `auth` for a `bearer` credential replaces the whole object, so include every header with its value each time.